Last week Hannah, office manager at an architecture studio, asked three contractors by email to join the studio's Claude organization. One of them has since turned down the job, and she wants to withdraw the offer.

The Claude API's beta Organization endpoints cover this with three calls on invites, the emailed requests to join an organization:

```
GET    /v1/organizations/invites
GET    /v1/organizations/invites/{invite_id}
DELETE /v1/organizations/invites/{invite_id}
```

List Invites, the first, returns the organization's invites. Get Invite, the second, retrieves a single invite by its ID. Delete Invite, the third, deletes a pending invite.

Hannah begins with the list to find the contractor's invite, then fetches it by ID to confirm that she has the right one. Since it is still pending, she sends the `DELETE` request with the same `invite_id`.